**On Claude Platform, I disabled Anthropic Human Review for a workspace and now Access Transparency is active there. I never asked for it. How do I disable it?**

You can't. Access Transparency, the record of Anthropic personnel viewing your data, comes on automatically with Enterprise Frontier Safeguards (EFS) or Enterprise Data Controls (in beta on Claude Platform), and there is no way to switch it off.

On Claude Platform and on Claude Models on Google Cloud (Anthropic managed), activation happens workspace by workspace, after any of these changes to that workspace:

- turning on EFS
- attaching a customer-managed key
- turning off Anthropic Human Review

Your change was the third one. On Claude Models on Google Cloud (Anthropic managed), using EFS is the only way to turn Anthropic Human Review off.